**Q: I can't save an agent that has fast mode on, yet the existing one runs without errors. It uses Microsoft Foundry, and we recently moved self-hosted Claude Managed Agents up from 0.16.0. Connected?**

Both symptoms fit one upgrade change. After an upgrade from 0.16.0 or earlier, some fast mode agents must be updated to meet the requirements for fast mode:

- agents that use it with Claude Opus 4.8
- agents that use it with any model on Amazon Bedrock, Microsoft Foundry, or a `bedrock-invoke` model gateway

Until you update yours, the existing agent runs at standard speed and reports no error, so the clean runs hide a slowdown. You also can't save such an agent, and you can't override a session's model with fast mode.